Some wrappers around the Claude Messages API surface the error body and nothing from the response headers. Such code can still learn where history changed ahead of a rejected thinking block, because the message usually ends with the first changed path, for instance "starting at `messages.2`" when earlier content is missing. Avoid a strict match on that ending: it varies by type of edit and is sometimes absent. The message is the 400 text of `error` mode, set through `thinking.block_binding.prefix_mismatch_behavior` with the beta header `thinking-binding-controls-2026-08-01`.